Keeping a secret out of the sandbox doesn't have to stop an agent from using it. On self-hosted Claude Managed Agents, an agent's commands can call a service while holding nothing more than a stand-in value. The substitution happens in the egress gateway, which swaps in the true secret on the agent's requests. The feature to set up for this is called environment variable credentials.